**Q: How does a company get approved for the Claude Mythos models?**

It applies to the Anthropic verification program that covers its use case. Claude Mythos 5.2, Claude Mythos 5.1 and Claude Mythos 5 are all listed with limited availability. Limited access means that a model is available only to organizations verified through Anthropic's verification programs, and the Cyber Verification Program is one example of such a program.

The restriction applies to each of the three Mythos versions, so choosing the older Claude Mythos 5 does not avoid it. Claude Fable 5.2, Claude Fable 5.1 and Claude Fable 5 are listed at the same per-token prices as the Mythos models of the same version number and carry no limited availability label.